**Top-level `cache_read_input_tokens` is above zero, so my advisor cache is hitting, right?**

That number can't tell you, because top-level `usage` fields cover only the executor, the model that does the main generation. For the beta advisor tool's own cache, enabled by `caching` on the tool definition, look inside `usage.iterations` at entries whose `type` is `"advisor_message"`.

On those entries, `cache_read_input_tokens` becomes non-zero from the second advisor call in the conversation onward. Each advisor prompt is the previous one with a single segment appended, so the prefix is stable: one call writes a cache entry and the next reads it. If later calls keep showing zero, check for `caching` being toggled mid-conversation or a `clear_thinking` `keep` value other than `"all"`.